**Zod schemas for TypeScript custom tools**

A Zod schema is the input schema of a custom tool (a function of yours that Claude can call) in the TypeScript Claude Agent SDK. It declares the arguments that the tool accepts, and the handler's `args` take their types from it. Calling `.describe()` on a field attaches a description that Claude sees.

```typescript
import { tool } from "@anthropic-ai/claude-agent-sdk";
import { z } from "zod";

const showPoint = tool(
  "show_point",
  "Format a coordinate pair",
  {
    latitude: z.number().describe("Latitude coordinate"),
    longitude: z.number().describe("Longitude coordinate")
  },
  async (args) => ({
    // args: { latitude: number; longitude: number }
    content: [{ type: "text", text: `${args.latitude}, ${args.longitude}` }]
  })
);
```